**A blocked Microsoft address can stop the Claude pane from loading**

Networks that block `appsforoffice.microsoft.com` can keep the Claude for Outlook add-in from loading in its pane. The repair has two parts: an IT administrator allows that address, and then the user opens the Claude pane again. The symptom that points to this possible cause is the message "Claude couldn't load Office's add-in library" shown in the pane.